**`name` in a Claude API tool definition**

The `name` field identifies a user-defined tool, and its value has to match this regular expression:

```text
^[a-zA-Z0-9_-]{1,128}$
```

The pattern permits uppercase and lowercase letters from A to Z, digits, underscores and hyphens, with a length from 1 to 128 characters. A value such as `get_weather` matches it. A value containing a space or a period does not.